**I've used contract review tools before, and I assume `dpa-review` in Claude for Legal's `privacy-legal` plugin needs to be told whether we're the processor or the controller. True?**

No, it works that out itself. The `/privacy-legal:dpa-review [file]` command is bi-directional, covering both the processor and the controller side of a data processing agreement (DPA), and it auto-detects the direction. You pass it the file:

```
/privacy-legal:dpa-review customer-dpa.pdf
```

It then reviews the DPA term by term against your team's playbook. The output includes proposed redlines and a policy consistency check, and like everything from the plugin, it is a draft for an attorney to review.